The Claude Code command `/deploy-tools:about` consists of a plugin prefix, `deploy-tools`, and a command name, `about`. A plugin author can choose that name by using it as a key in an object map in the manifest, `.claude-plugin/plugin.json`. The same manifest field alternatively takes a path to a flat `.md` command file or a directory, or an array of such paths. That field is `commands`.

```json
{
  "name": "deploy-tools",
  "commands": {
    "about": { "content": "Explain what this plugin provides." }
  }
}
```